`client.skills` has a language-specific spelling in several Claude SDKs. It is the non-beta namespace for the Skills API, which manages Agent Skills, and it replaces the beta namespace during a migration off the `skills-2025-10-02` beta.

| Language | Non-beta namespace | Beta namespace it replaces |
| --- | --- | --- |
| Default form, as in Python | `client.skills` | `client.beta.skills` |
| C#, Go | `client.Skills` | `client.Beta.Skills` |
| Java, Rust | `client.skills()` | `client.beta().skills()` |
| PHP | `$client->skills` | `$client->beta->skills` |